# Code review: summarizing Claude Desktop deployment updates

This Python function takes one `claude_desktop_deployment_configuration_updated` activity from the Compliance API (`GET /v1/compliance/activities`) and labels the changed settings for a team digest.

```python
def summarize(activity):
    for path in activity["identity_settings_changed"]:
        print("inference edit:", path)
    for path in activity["local_execution_settings_changed"]:
        print("org-wide edit:", path)
```

**Both arrays are optional.** Indexing fails when a field is absent, so read them with `.get()`.

**"Inference edit" is too narrow.** The identity array does hold inference settings: `inference.provider` and its region, the Vertex AI project, the Azure AI Foundry resource and tenant, the Bedrock sign-in account, role and region, the credential kind, the AWS region passed to a credential helper program, and OAuth, OIDC or workforce client ids, audience and billing project. It also holds `claudeAiImport.oauthClientId`, the claude.ai import client id, and a managed MCP server's preset, search provider, tenant, client, cloud and scope, for example `mcp.managedServers["<server name>"].tenantId`.

**"Org-wide edit" is wrong for some paths.** The local-execution array lists added, changed or removed settings organization-wide and per group. Besides paths like `inference.credential.command` and `mcp.localStdioEnabled`, it reports `group_settings["<group id>"].mcp.managedServers` when a group's managed servers change and `group_settings.entries` when the groups' priority order changes. It gives paths only, never values.

**Version 1 needs its own label.** On the configuration's first version, both arrays list every such setting the configuration states.

```python
def summarize(activity):
    verb = "stated" if activity["version"] == 1 else "added/changed/removed"
    for path in activity.get("identity_settings_changed", []):
        print("identity", verb, path)
    for path in activity.get("local_execution_settings_changed", []):
        print("local execution", verb, path)
```